**Decision guide: does the Cloudflare connector for Claude fit the task?**

The Claude marketplace on claude.com lists a Cloudflare connector, with an "Add to Claude" link on its page. Three checks show whether it matches a given piece of work.

**Check 1: the goal.** The connector is meant for building websites and applications and for managing a Cloudflare account. A task of either kind is within its stated purpose.

**Check 2: the resource.** If the task involves Workers, DNS, R2, D1, KV or Zero Trust, the resource is one that the listing names outright. A resource missing from those six is not thereby excluded, because the listing says "and more" and describes the scope in these words: "Use the whole Cloudflare API from Claude."

**Check 3: the action.** Someone who needs to find information can search the Cloudflare API and the docs. Someone who needs to work on an account can read existing resources, create new ones, update them or delete them. A task that combines the two, such as searching the docs and then updating a DNS resource, follows the order that the listing describes, with the search first and the action second.

When the task passes these checks, the user works with a set of eight tools. Five are named `docs`, `search`, `execute`, `whoami` and `submit_feedback`. The other three are `workers_diagram`, `d1_studio` and `d1_raw`.